**Q: Twenty minutes ago I disabled the MCP connector for our organization in the Claude Console, yet requests with remote servers still succeed. Did I miss something?**

Possibly nothing, because a change to this setting can take up to an hour to apply. Confirm that the control you changed is **Allow access to the MCP connector**, on the **Capabilities** page of the Claude Console. An organization admin turns it off there, and it is on by default.

The MCP connector is the beta feature that links the Messages API to remote Model Context Protocol (MCP) servers through `mcp_servers`. Check your platform as well: the setting exists only on the Claude API, Claude Platform on AWS, and Claude Models on Google Cloud (Anthropic managed).